Key and bucket failures in Enterprise Frontier Safeguards (EFS) differ in how many customers they touch. For a platform, a business that sends its customers' traffic to Claude, a failure of its own key or bucket reaches every customer whose traffic uses them. When the key or bucket that fails belongs to a customer, the effect usually stays with that one customer. The word "usually" matters, since containment to a single customer is the typical outcome and is not stated as a guarantee.